One tool, `get_credit_factors`, makes up the whole tools list on the Claude marketplace page for a plugin that offers "Credit score factors & insights." The plugin is Intuit Credit Karma, which can be added to Claude and which, by its listing's account, helps users understand their credit health.